**Q: So Terraform says `server_tools` is supported for the model we picked. That guarantees web search will work for my team, yes?**

No, for two reasons. In the Anthropic Terraform provider's `anthropic_models` data source, `capabilities.server_tools` tells whether a model supports the web search and code execution server tools, and its `supported` value is true when the model supports at least one of them. A true value could come from code execution alone.

The second reason is that model support and your organization's settings are separate matters. A tool that the model supports can still be rejected for your organization, for example when an admin has turned web search off.